**Everyone at my company suddenly wants an Agent Skill for something. How do I decide which ideas deserve one?**

That decision is the planning stage, the first of six in the enterprise lifecycle for Agent Skills. Look for workflows that are repetitive, that are error-prone, or that require specialized knowledge. Map those workflows to organizational roles, then determine which ones are candidates for Skills. A candidate then moves through the remaining stages. The whole sequence is:

1. Plan
2. Create and review
3. Test
4. Deploy
5. Monitor
6. Iterate or deprecate

A practical intake form would ask each requester which of the three traits their workflow has and which role performs it.